**Worked example: cleaning a draft quote from `quote-build`**

`quote-build` is the quoting skill in the Claude for Manufacturing plugin. Suppose the plant has a confirmed labor rate of 71.00/hr on file and a draft customer quote contains these lines:

```
=== CUSTOMER QUOTE — SENDABLE ===
Priced for delivery to your Fairview dock.
Labor at 71.00/hr.
Standard margin applied.
No customer was named, so the default margin applies.
=== END ===
```

The plugin's outbound check reads this block alone before anything is sent.

- *Delivery line:* it stays, because the customer needs to know the delivery location that the price assumes.
- *Labor line:* it fails. No rate value is allowed, whether it comes from an `MFG_*` variable or the plant profile, confirmed or placeholder. Replacing it with the rate times hours would fail too, as a figure that is a rate times something.
- *Margin line:* it fails, because the word "margin" is barred in any form.
- *Default-rule line:* it fails. It describes how the price was arrived at, as a customer-specific rule or discount tier would, and it reveals policy.

The internal material moves outside the sendable block:

```
=== CUSTOMER QUOTE — SENDABLE ===
Priced for delivery to your Fairview dock.
=== END ===

=== INTERNAL COST SHEET — NOT FOR CUSTOMER ===
Labor at 71.00/hr.
No customer was named, so the default margin applies.
=== END ===
```

The rate is shown in full on the cost sheet. That is deliberate, since the skill exists so that an estimator can see and defend the cost basis, and a write-only rate would make that impossible. Internal notes, candidate supplier lists, what is paid today and the figures block likewise stay outside any sendable block, and the cost sheet's own delimiters tell a reader at once which document is internal.